A full network filesystem, or an exhausted quota on one, leaves Claude Code unable to write its login. Whether the login is fresh or just renewed, saving it to the plaintext `.credentials.json` file needs free space. For someone whose Claude Code configuration directory lives on a network filesystem (a network-mounted home directory, for example), this is the thing to inspect when requests fail with `API Error: 401`: look at both the free space on the filesystem and the personal quota there.